**Clicking a button or choosing an option in a Claude Code mod test**

Suppose a mod draws a `Select` keyed `size` that offers an option valued `large`, and a `Button` keyed `more`. To choose the option as a person would, the test gives the key and the option's value to `select`. To activate the button, it gives the button's key to `press`. Both methods live on the handle, called `ui` in this TypeScript, that comes back from `$.ui.mount` once the mod's `ui.render` hook has drawn the site.

```typescript
await ui.select({ key: 'size', value: 'large' }) // picks "large" in the Select
await ui.press({ key: 'more' }) // presses the Button
```